**Q: Our custom tool creates a support ticket. After a network drop, the Managed Agents client made the same ticket twice. How could that happen?**

A likely cause is the reconnect logic. A custom tool is one that your client runs, sending the result back to the Claude Managed Agents session afterwards. If the tool finished but sending its result failed, the session's event history shows that call as still waiting, just like a call that never began. A client that runs everything that appears to be waiting then executes it again.

The rule is that no call is ever started twice. The history alone can't enforce it, so record each call's ID before starting and its output before sending, in storage that outlives the client. For a recorded call, resend the output, or send an error result stating that the outcome is unknown.